An engineering manager preparing a budget request needs evidence that an AI coding tool changes output, preferably measured against comparable colleagues. Smartsheet's reported results for Claude Code use that kind of comparison. The company said its 500+ engineers using Claude Code shipped 3x more code and merged 31% more pull requests than peers on the same teams. Two other figures have different baselines, and the manager should keep them apart. Smartsheet's highest-performing engineers reached 5 to 7x their own previous output, which is a before-and-after number for the top group only. Cycle time dropped 28%, and that figure covers the organization as a whole. All of these are Smartsheet's results, as given in Anthropic's case study of the company.